# Questions and answers: what a new session starts with in Claude Desktop on 3P

**The first model in our `inferenceModels` list is also in `deniedModels`. Which model do new sessions use?**
In Claude Desktop on third-party (3P), they use the next model in the list that isn't off. `deniedModels` (version 20.10192.0 or later) wins over the list: the picker hides a denied model, and the app starts no chat, task, or Code session on it.

**We use model discovery with `"defaultModel": "claude-sonnet-5"`, but our provider's ID has a prefix. Does it match?**
Yes. In version 20.24353.0 or later, with `inferenceModels` unset, a Claude model ID in `defaultModel` also matches the provider's dated or prefixed ID for that model. That includes an ID beginning with `global.`. Entering the provider's full ID, such as `eu.anthropic.claude-sonnet-5`, makes sessions start in one geography.

**What does the Effort control in the model picker do?**
Users choose an effort level with it, which is the amount of thinking Claude puts into each response. Answers become more thorough at higher levels, but they take longer and use more tokens.

**At which level does a model begin?**
Without configuration, each model begins at the level that Anthropic recommends for it.

**Why is the starting level marked Recommended for one model and Default for another?**
**Recommended** marks Anthropic's recommended level. **Default** marks a level set by your `defaultModelEffort`, the starting level for the default model, or by `maxEffort`, the cap on a model's entry.

**One device shows Default although we configured neither key. Why?**
Check its version. Before Claude Desktop 19.28495.1, the mark reads **Default** in every case.